**I assumed a monitoring agent would rank academic papers above blog posts. Does Field monitor work that way?**

Its prompt judges by content, and its own examples favor a blog post over a paper. The Field monitor quickstart for Claude Managed Agents ends its instructions with this filter:

```text
Be ruthless about signal. A paper that restates a known result with a new benchmark is noise. A blog post that says "we shipped this in prod and here's what broke" is signal.
```

So a paper whose only addition is a fresh benchmark for an established result counts as noise, while a report of what failed after a production launch counts as signal. Papers as a category aren't excluded, since arXiv is among the places the agent is told to search.